**Where do I actually get the key that my code uses to talk to a self-hosted Claude Managed Agents server? I've never run this before and can't tell where it's issued.**

It comes out of setup. When you set up a self-hosted Claude Managed Agents deployment, setup generates the server API key, and your applications use that key to authenticate requests to your server. If you have used the Managed Agents service that Anthropic hosts, think of the job a Claude API key does there: the server API key does that job for your own server. A Claude API key can still appear in a self-hosted deployment, but in a different role, as one possible inference credential that the server uses for its model calls.